**Telling Claude Code a write is safe to repeat**

Owen builds an HTTP server that connects his company's issue tracker to Claude Code over the Model Context Protocol (MCP). Setting an issue to "done" twice leaves the same result, and he wants Claude Code to know this, so a dropped connection needn't fail the call.

Claude Code can repeat a call that was pending when a connection to an HTTP server or claude.ai connector closed, once, on a new connection. Owen marks a tool as safe by setting one of two `annotations` to `true` in its `tools/list` entry:

* `idempotentHint`: the tool can change something, and calling it again with the same arguments is safe.
* `readOnlyHint`: the tool changes nothing.

His status tool changes data, so `idempotentHint` is the right one:

```json
{
  "name": "set_issue_status",
  "annotations": {
    "idempotentHint": true
  }
}
```

A tool that only fetches an issue gets `readOnlyHint`.